**Q: I switched session recaps on in Claude Code's `/config` menu, but they still don't show up. Could something be overriding the toggle?**

Check whether the environment variable `CLAUDE_CODE_ENABLE_AWAY_SUMMARY` is set. It overrides session recap availability and ranks above both the `/config` toggle and the `awaySummaryEnabled` setting. A value of `0` forces recaps off no matter what the toggle says. A value of `1` goes the other way and forces recaps on even when `awaySummaryEnabled` is `false`. On macOS, Linux or WSL, print the current value in the shell where you launch `claude`:

```bash
echo $CLAUDE_CODE_ENABLE_AWAY_SUMMARY
```

If it prints `0`, remove the variable or change it to `1`, then relaunch Claude Code.